Whether a client's record can be cleared under their state's rules is the question legal aid teams can work through with The Access Project's Record Clearance artifact in Anthropic's Claude for Legal gallery. Two other interactive tools there rest on D.C. law. One helps attorneys judge whether a criminal record qualifies for sealing (Record-Sealing Screener), and the other helps them spot mistakes in a landlord's rent ledger while preparing an eviction case (Rent Ledger Reviewer). Both were built by Rising for Justice.